Buyers usually pass through several marketing channels before converting, so a marketer needs a way to decide which of those touchpoints earns credit for the conversion. That decision is called attribution. Last touch, first touch, linear, time decay, position-based (U-shaped) and data-driven are the six common models for it described in the `/performance-report` skill of Anthropic's marketing plugin, found in the anthropics/knowledge-work-plugins repository.